A language tutoring startup's administrator cleaned out the scope list on the Keycloak client for its self-hosted Claude Managed Agents deployment. She removed everything visible except `basic` and considered the job done.

Two entries are probably still attached. On the **Client scopes** tab, the list has a second page, where `roles` and `web-origins` appear. When Keycloak accepts the deployment's workload authorization grants, every client scope other than `basic` comes off this client, those two included. She also opens the client's dedicated scope and turns off **Full scope allowed**.

A leftover `roles` scope is what the operator's scope test targets before use: that test adds `roles`, and it must get `invalid_scope`. Scopes for the MCP server are attached later, each as an optional client scope.